To avoid an API call before every request, the developer of a podcast-transcript search tool built a lookup table of token counts, measured once on Claude Haiku 4.5 for each stored episode. She now wants to point the tool at Claude Haiku 5.5 and wonders whether the table carries over.

It does not. A tokenizer is the component that divides text into tokens, the units in which Claude counts input and output. Claude Haiku 5.5 does not share its tokenizer with Claude Haiku 4.5. It uses the newer tokenizer that Claude 4.7 and later models use.

Her table therefore describes a different way of splitting text. Under the newer tokenizer, an unchanged transcript counts as approximately 30 percent more tokens than it did on Claude Haiku 4.5, and the exact difference depends on the content. She should rebuild the table by recounting each transcript for Claude Haiku 5.5.